A low-code automation tool at a property management company asks for a base address and a list of headers before it will fetch anything. The developer configuring it wants nightly figures on how leasing staff use Claude, and prefers to test with cURL first. The company is a Claude Enterprise organization, which makes the Claude Enterprise Analytics API the place to get engagement and adoption data.

Its endpoints all live under one address:

```
https://api.anthropic.com/v1/organizations/analytics/
```

A cURL request carries two headers. The `x-api-key` header holds the Analytics API key, an Enterprise Admin API key with the `read:analytics` scope that the primary owner creates in claude.ai. The `anthropic-version` header is included alongside it. A Console Admin API key (`sk-ant-admin01-...`) cannot call these endpoints.